**Next and Previous buttons for an activity viewer**

Marta is adding page navigation to a small tool that lists Claude activity, and she wonders whether to decode the last row's marker to compute where the following page starts. She should not. The Claude Compliance API's `GET /v1/compliance/activities` uses cursors, meaning position markers that the response hands back.

For the Next button, she sends the most recent response's `last_id` as `after_id`. For Previous, she sends its `first_id` as `before_id`.

```http
GET /v1/compliance/activities?after_id={last_id}
GET /v1/compliance/activities?before_id={first_id}
```

Both directions are relative to the chosen `order`, which is `desc` (newest first) by default or `asc` (oldest first). The cursor values are opaque strings whose format may change without notice, so her code stores and resends them unparsed. A page may be shorter than `limit` while `has_more` is `true`, so only `has_more` being `false` signals the end.